An IT manager at a furniture manufacturer would like to type an ordinary question about the company's laptops and servers, get an answer, and then do something about it without switching to another window. His team already manages its devices in LogMeIn Resolve, a unified endpoint management (UEM) and remote monitoring and management (RMM) platform.

The LogMeIn Resolve connector, listed in the Claude marketplace on claude.com, is built for this. It brings a user's Resolve environment into Claude, so the manager can ask about his device fleet in plain language and act on the answer in the same place. The listing has an "Add to Claude" link. There is one prerequisite: the connector requires a LogMeIn Resolve account, which his team already has.